`workspaces.type` set to `"all"` gives a Claude API telemetry destination (beta) the widest coverage. The OpenTelemetry destination then receives spans for every workspace in the organization: the default workspace, archived ones, and any created in the future. No workspace list exists for this type.

```json
"workspaces": {
  "type": "all"
}
```

In the response, this variant is the `BetaTelemetryDestinationWorkspacesAll` object.